**Which permission mode a Claude Code session begins in**

On Claude Code v2.1.283 or later, interactive terminal sessions and VS Code sessions share a built-in starting permission mode. Before v2.1.283, that mode is the built-in starting one on just four plans: Pro, Max, Ultra, and Team. The mode in both cases is auto mode, where a classifier model reviews actions in the user's place so that most of them run without a prompt.